Support engineer Hana is debugging a Windows app that captures shared screens in Zoom. Frames sometimes go quiet, and she wants a log line showing when the stream of raw data is switched on or off.

The Zoom Meeting SDK for Windows reports this through the renderer delegate, the app's implementation of `IZoomSDKRendererDelegate`. Its `onRawDataStatusChanged` callback is called when the renderer status changes and receives a `RawDataStatus` value such as `RawData_On` or `RawData_Off`. The example in the partner-built Zoom plugin (Anthropic's knowledge-work-plugins repository) logs both values and prints any other status in a default branch:

```cpp
void ZoomSDKShareRendererDelegate::onRawDataStatusChanged(RawDataStatus status) {
    switch (status) {
        case RawData_On:
            std::cout << "[Share] Raw data: ON" << std::endl;
            break;
        case RawData_Off:
            std::cout << "[Share] Raw data: OFF" << std::endl;
            break;
        default:
            std::cout << "[Share] Raw data status: " << status << std::endl;
    }
}
```